**Resumable Messages by platform, with exceptions**

Resumable Messages has beta status on every platform that offers it. The feature continues a paused Claude turn with a token.

| Platform | Status | Exception |
|---|---|---|
| Claude API | beta | |
| Amazon Bedrock | beta | Not in AWS GovCloud |
| Amazon Bedrock (bedrock-runtime) | beta | InvokeModel only, not Converse; not in AWS GovCloud |
| Claude Platform on AWS | beta | |
| Claude Models on Google Cloud (Anthropic managed) | beta | |
| Claude Models on Google Cloud (Google managed) | beta | |
| Microsoft Foundry | beta | |